`with_response()` and middleware both expose the HTTP status in the Anthropic Rust SDK (beta), at different scopes. `with_response()` applies to one call and returns the status, headers and body:

```rust
let response = client.messages().create(params).with_response().await?;
println!("{} {:?}", response.status(), response.headers());
println!("{}", response.into_body().text());
```

Middleware, built with `middleware::from_fn()`, is set on the client and runs your code around each request:

```rust
let log = middleware::from_fn(async |request, next| {
    let response = next.run(request).await?;
    println!("{}", response.status());
    Ok(response)
});
let client = ClientBuilder::from_env().middleware(log).build()?;
```